**The restricted subagent model warning in Claude Code**

The restricted subagent model warning was added in Claude Code 2.1.223 on August 6, 2026. It appears when a requested subagent model is restricted and the parent model runs instead. Four kinds of requester were covered by the release: workflow agents, forked skills, slash commands and resumed background agents.